A larger Claude model can be a latency candidate on the Claude API, since a more capable model sometimes finishes a task in fewer turns. For that reason the candidate list is drawn from the model lineup above the current model as well as below it. Moving up costs money, and the amount that the larger model adds per task counts against the cost limit.